**Comparing the two lists of systems that Blaze SQL supports**

The Claude marketplace listing for the Blaze SQL plugin names supported databases and data warehouses in two places, a short summary line and a longer description. The two lists overlap but are not identical, so checking a particular system means reading both.

Eight systems appear in both places: Microsoft SQL Server, Azure SQL Database, PostgreSQL, MySQL, MariaDB, Oracle, SAP HANA and Redshift. The summary line shortens the first two names to "SQL Server" and "Azure SQL."

Six systems appear only in the longer description: Snowflake, BigQuery, AWS Athena, SQL Anywhere, Databricks and ClickHouse. Together with the eight shared names, they make up the fourteen systems that the description says BlazeSQL connects to.

Two systems appear only in the summary line: Microsoft Fabric and Azure Synapse. That line ends its list with "& more."

The two passages also differ in how they describe the plugin's purpose. The summary line says that the systems can be queried with shared context, governance and observability, and it adds that the plugin "Works in Claude dashboards." The longer description says that BlazeSQL lets Claude query a company's database or warehouse with all the context needed to reach correct answers. Both statements are claims made by the listing.